**Anthropic's finding on how effective skill creators work**

In its Complete Guide to Building Skills for Claude, Anthropic reports finding that the most effective skill creators iterate on a single challenging task until Claude succeeds, and then extract the winning approach into a skill. According to Anthropic, this method leverages Claude's in-context learning and provides faster signal than broad testing. The guide adds a second step: once a working foundation exists, the author should expand to multiple test cases for coverage.